Two cloud platforms swap out the login step when the `ant` CLI is used for Claude Managed Agents. With Claude Models on Google Cloud (Anthropic managed), the user needs the latest `ant` release and carries out that platform's own setup steps instead of `ant auth login`. With Claude Platform on AWS, the substitute for that command is a region and a workspace ID, supplied by setting `AWS_REGION` and `ANTHROPIC_AWS_WORKSPACE_ID`.